**Git reads fail on a split index or refuse to search submodules**

Two symptoms trace back to Claude Code 2.1.353 (December 18, 2026): a git read that fails on a split index, and one that refuses to search submodules. Both concerned reads done without workspace trust. Running `git update-index --no-split-index` undoes the split index behind the first symptom. The release marked this as a breaking change to the self-hosted runner.